# How to prepare Claude Tag to work with a tool

These steps apply to Claude Tag, the second generation of the Claude app in Slack. They are carried out by an Owner or by a Claude Tag admin, a member whose custom role includes the **Claude Tag Admin** permission (available on the Enterprise plan).

1. **Choose a plugin.** A plugin is a package of skills, and its purpose is to teach Claude to use one specific tool or follow one specific process. For a common tool, see whether Anthropic provides a plugin. You can also add your own.

2. **Decide where the plugin goes.** One option is a bundle, a named set of connectors, repositories, allowed domains, plugins, and instructions for one kind of work. The other option skips the bundle and adds the plugin straight to all of Slack, to a workspace, or to a channel.

3. **Open the right page.** In Claude Tag admin settings, go to **Claude's access** and select the **Channels** tab. From there you open the separate pages for all of Slack, each workspace, and each channel, where bundles, connectors, plugins, and instructions are added. A connector is a service that Claude Tag reaches with a credential of its own.

4. **Check the credential's rule.** Agent Proxy, the network layer that injects credentials into Claude's outbound requests, tests each request against match conditions called rules. The rule belonging to a credential decides which requests that credential can be attached to.

5. **Confirm that something allows the traffic.** When no rule, no domain entry, and no environment network access setting allows a request, it is blocked. The environment is the sandboxed compute configuration that a session runs in.